**Three messages that deliver a file to Claude**

Once Claude has issued `view` through the text editor tool (`str_replace_based_edit_tool`), the next move belongs to the developer's code, which opens the file itself. Its next Claude Messages API request keeps the `tools` definition unchanged and carries three messages: the user's original prompt, the assistant turn with both its text and `tool_use` blocks, and a new `user` message shaped like this:

```json
{
  "role": "user",
  "content": [
    {
      "type": "tool_result",
      "tool_use_id": "<id of the tool_use block>",
      "content": "<file contents>"
    }
  ]
}
```

The block holding the file text is called a `tool_result`.